**Do I need an "is it already attached?" check before attaching a Claude Tag Bundle to a Slack workspace?**

Not for avoiding duplicates. A Claude Tag Bundle is attached to a given Slack channel or workspace at most once. If you send the attach request again, the API returns `200` along with the existing Bundle target, the record of that attachment, and creates nothing new.

Detaching isn't symmetrical. Once the Bundle has been detached, a repeated detach request returns `404`. A cleanup script that might run twice should be ready for that status on the second pass instead of expecting another success. These rules come with the Claude Tag API, which is in beta and available only to Claude Enterprise organizations.